**Getting schema-conformant tool inputs on the 5.1 models**

Strict tool use and structured outputs are the two features that guarantee tool inputs match your schema on Claude Fable 5.1 and Claude Mythos 5.1. They matter because a request to either model comes back with a 400 error if its `tool_choice` type is `tool` or `any`; the models shipped on September 1, 2026 without support for those values. Requests whose `tool_choice` type is `none` or `auto` behave as before and need no change.